A support engineering lead notices that each person on his team investigates a broken website help widget differently. One starts with keys, another with event logs, and handoffs repeat work. He wants everyone to follow a single sequence.

The Contact Center Web 5-Minute Preflight Runbook, part of the partner-built Zoom plugin in Anthropic's knowledge-work-plugins repository, supplies one for Zoom Contact Center web integrations. It is meant for use before deep debugging and has eight steps in this order:

1. Confirm the integration surface.
2. Confirm the required credentials.
3. Confirm the lifecycle order.
4. Confirm event and state handling.
5. Confirm cleanup and upgrade posture.
6. Run the quick probes.
7. Use the fast decision tree, which maps failures to causes.
8. Consult the source checkpoints, which list official docs and raw docs.

His engineers can then report the step number they reached.